A language-learning app calls Claude through a homemade HTTP wrapper. Over time the wrapper has grown code to retry failed requests, code to parse partial replies as they arrive, and a tangle of error checks. Now a second service in another programming language needs the same thing, and nobody wants to write it twice.

Anthropic's client SDKs for Claude Platform have streaming, retries and error handling built in. They exist for Python, TypeScript, C#, Go, Java, PHP and Ruby, and there is a Rust SDK in beta. The team can replace the wrapper with the SDK for each service's language. For a Python service and a Go service, the installs are:

```bash
pip install anthropic
go get github.com/anthropics/anthropic-sdk-go/v2
```

A Rust service could be covered too, provided the team accepts that SDK's beta status.